**I turned off a few things in `/plugin` and now `/diff` in Claude Code looks different. I thought the diff view was core and couldn't be affected?**

It can be affected. The diff panel (shown beside the conversation in fullscreen rendering) and the diff dialog (shown above the prompt in the classic renderer) are both supplied by `cc-plugin-diff`, which is one of the mods built into Claude Code. Disabling that mod in `/plugin` doesn't remove the `/diff` command. The command falls back to Claude Code's earlier panel and diff viewer, which would explain the different look. Check in `/plugin` whether `cc-plugin-diff` is among the items you disabled.